**Hiding terminal-bound commands from a remote or mobile menu**

A remote or mobile client built on the TypeScript Agent SDK may want to leave commands such as `exit` out of its menu, since their interface is tied to the local terminal. From Agent SDK v0.3.229 onward, the init message `SDKSystemMessage` identifies that subset of `slash_commands` in `terminal_slash_commands`. An empty list is never sent, so default a missing field to `[]`. Hidden commands remain sendable like the rest.

```typescript
import { query } from "@anthropic-ai/claude-agent-sdk";

for await (const message of query({ prompt: "Hello" })) {
  if (message.type === "system" && message.subtype === "init") {
    const hidden = message.terminal_slash_commands ?? [];
    const menu = message.slash_commands.filter((c) => !hidden.includes(c));
    console.log(menu);
  }
}
```